The token response is one place to check when you test a Sign in with Claude OAuth app (beta): it should hold an `id_token`. The other place is Claude's approval page, where the user approves the sign-in, and it should display your app's name. Run the test by signing in as one of the app's test users, since a new app is in testing and admits nobody else.